Every month Nadia, who handles onboarding at a state archive, compares a spreadsheet of hires and departures with the user list in Claude for Government. She would rather have the agency directory drive the list.

SCIM provisioning does that. SCIM is the standard protocol that identity providers use to push users and groups to a connected service automatically, so accounts are created, updated, and deactivated in step with the directory.

Connecting it is optional. A tenant without SCIM creates users the first time they sign in. A tenant with SCIM can still gain people that way: someone the directory has never sent gets an account at first sign-in if a sign-in rule, a routing rule that runs each time a person signs in, covers them. Nadia should therefore expect people to join either by signing in or through the directory.